A long session with default subagent fan-out has three kinds of moments to mark: the start, the stretch in the middle, and the end. Anthropic's Python orchestration mode example for the Claude API marks them with mid-conversation system messages. The complete announcement is delivered a single time, a one-line refresher returns at the interval set by `TURNS_BETWEEN_REFRESHERS = 10`, and a closing notice is delivered a single time. In code, those strings are `MODE_ENTER`, `MODE_REFRESH` and `MODE_EXIT`.